Halfway through installing a private tool connection for a bike-share operations agent, a developer hits a puzzle. The token exchange succeeds, and the very next API call returns `403`.

With MCP tunnels on Claude Platform, in research preview, the setup component gets its access to the Tunnels API by exchanging an OIDC JWT through a federation rule. A `403` from the Tunnels API after a successful exchange has two possible explanations:

- The rule's scope does not include `workspace:manage_tunnels`.
- The service account attached to the rule is not a member of the workspace that the tunnel belongs to.

The remedy addresses both. Set the federation rule's scope so that it includes `workspace:manage_tunnels`, and add the rule's service account to the tunnel's workspace. Then run the setup component again.